A consultancy installs the same admin script for two clients, a brewery and a bicycle retailer. Adding a plugin for Claude fails for both, yet the logs show two different codes that mention encryption keys.

Both clients call the Claude Tag API (beta, Claude Enterprise organizations only), and both got a `400` Bundle error about customer-managed encryption keys (CMEK). The codes differ in who receives them:

| Code | The organization |
| --- | --- |
| `cmek_operation_unsupported` | Uses CMEK |
| `cmek_not_ruled_out` | Uses CMEK, is approved for it, or has a setup in which Anthropic can't rule it out |

The refused changes are identical: adding repositories or plugins to a Bundle, and adding or updating its credentials or domain entries. The script can handle both codes in one branch that tells the client to ask its Anthropic account team what the organization can change.